Session transcripts in Claude Managed Agents (beta) persist until the developer deletes them. A session, which is created from an agent and an environment and can reference vaults of user credentials, is a stateful resource, so its transcript is not removed automatically. This persistence is stated alongside the zero data retention (ZDR) status of Managed Agents, which is not eligible for ZDR except for self-hosted Managed Agents under Legacy ZDR.